While waiting for a bus, a vintage clothing seller opens her own Big Cartel shop on her phone. Finding the jackets takes several taps, the item tiles are hard to read, and a prompt sits on top of the products.

BigCartel Sales & CRO Skills - Automations.app, a plugin in the Claude marketplace, has a skill for phone shopping: `improve-big-cartel-mobile-navigation`. Its purpose is to make a Big Cartel storefront easier to shop on mobile, and the listing names three ways it does so. Clearer home and category paths apply to her trouble reaching the jackets. Accessible product cards apply to the tiles that show each item. Nonblocking calls to action, prompts that do not get in the shopper's way, apply to the one covering her products. She gets the skill by adding the plugin through "Add to Claude" on its listing.